**Finding out whether a device's Claude Code settings override the Claude Desktop policy**

An administrator's Claude Desktop policy reaches Claude Code as managed policy values, but a computer's own Claude Code managed settings can take their place. Starting with version 5.1231.0, Claude Desktop detects this by asking Claude Code directly: does it apply the values that were sent? The question goes out whenever Claude Desktop launches Claude Code locally, for a Code tab session or a Claude tab session alike. This behavior is the policy status check on the device, and it doesn't handle SSH or WSL sessions, which have checks of their own.